**Q: Does the Node.js sample in the Zoom plugin fetch a fresh token on every API call, or is it smarter than that?**

It caches. The Zoom plugin's Authentication Guide, in Anthropic's `knowledge-work-plugins` repository, defines a `ZoomAuth` class built on axios for Server-to-Server OAuth. After fetching a token, the class saves it along with its expiry time:

```javascript
this.token = response.data.access_token;
this.tokenExpiry = Date.now() + (response.data.expires_in * 1000);
```

Its `getAccessToken()` method begins with this check:

```javascript
if (this.token && this.tokenExpiry > Date.now() + 60000) {
  return this.token;
}
```

The 60000 milliseconds equal 60 seconds, so the stored token is reused only while more than a minute of life remains. With no token, or with 60 seconds or less left, the method requests a new one.